`/v1/organizations/claude_tag/` is the path prefix of the Claude Tag API, which Anthropic made available in beta on October 23, 2026. Its endpoints read and changed Claude Tag settings on Slack workspaces and Slack channels, reported which settings applied in a given channel along with the origin of each one, and attached Access bundles. The beta header was `experimental-claude-tag-2026-10-21`. Availability was limited to Claude Enterprise organizations; Claude Platform (Claude Console) organizations were excluded.